**Q: If someone picks "always allow" in my Claude Agent SDK app, where does the rule get saved so it still holds next session?**

It goes into `.claude/settings.local.json`, provided you echo back a suggestion whose destination is `localSettings`. The third argument of the `canUseTool` permission callback (`can_use_tool` in Python) carries `suggestions`, ready-made `PermissionUpdate` entries that each describe a permission rule. Returning a `localSettings` entry in the allow result's `updatedPermissions` (`updated_permissions` in Python) writes the rule to that file, so future sessions skip the approval prompt for matching calls.

To pick those entries out in TypeScript:

```typescript
const persist = suggestions.filter(
  (s) => s.destination === "localSettings"
);
```

Don't offer always-allow in TypeScript when the request's options carry `suppressAlwaysAllowRule: true`.